**Q:** When Claude gets an unfamiliar three-statement workbook, how is it supposed to work out what drives what?

**A:** Excel's own auditing tools come first. The 3-statement-model skill in Anthropic's anthropics/financial-services repository has Claude use Trace Precedents/Dependents (Formulas → Trace Precedents) to understand how cells relate, and open Formulas → Name Manager to find named ranges that may control key inputs. Claude then maps which tabs feed into others, for example Assumptions → IS → BS → CF, where IS is the Income Statement, BS the Balance Sheet and CF the Cash Flow Statement. It notes any supporting schedules and how they link to the main statements, and it documents the template's specific line items and structure before populating anything.